Elena, an IT administrator at a university department, has a mixed list for the week: set up accounts for new lecturers, change settings on recurring seminars and fetch last term's lecture recordings. She wants a separate lookup page for each job.

The Zoom plugin in Anthropic's knowledge-work-plugins repository includes the `build-zoom-rest-api-app` skill, which links reference material for the Zoom REST API by topic:

- Meetings (`references/meetings.md`) covers CRUD (create, read, update, delete), types and settings.
- Users (`references/users.md`) covers provisioning and management.
- Recordings (`references/recordings.md`) covers cloud recording access and download.
- AI Services (`references/ai-services.md`) holds the Scribe endpoint inventory.
- GraphQL Queries (`examples/graphql-queries.md`) describes an alternative query API, which is in beta.

Elena uses Users for the lecturers' accounts, Meetings for the seminar settings and Recordings for the downloads. If she considers GraphQL, its beta status applies.